**Does Claude's reply take up room in its context window, or is the window only about what I send in?**

The reply takes up room too. In the Claude API, the context window is all the text the model can reference while it generates a response, and that includes the response being written. A long prompt and a long answer draw on the same space. You can think of the window as the model's "working memory" for the request. That working memory is separate from the large corpus of data the model was trained on. When someone asks how big a Claude model's context window is, they are asking how much text it can reference during a generation, not how much data went into its training.